**Q: Writing retry logic for Claude Tag channel removals. Is 503 a resend or a stop? I suspect the skills on the channel trigger it.**

Resend it. A `503` from a removal in the Claude Tag API, a beta for Claude Enterprise organizations only, means that the API couldn't read the settings it needs to check whether Claude is on in the channel. The request removed nothing, so the correct handling is to send it again.

Skills don't stop a removal. Neither do a channel's plugins or its channel managers, so you don't need a step that clears them out before the retry. Keep the `400` responses out of this retry path, since each of those calls for a different action.